**I'm going through what Buffer exposes to Claude. Setting posts aside, what are the tool names for accounts, channels and ideas?**

Buffer's plugin in the Claude Marketplace lists three tools for the account and its channels and three for ideas. The account and channel tools are `get_account`, `get_channel` and `list_channels`. The idea tools are `create_idea`, `list_ideas` and `list_idea_groups`. In Buffer, a social media planning and scheduling tool, ideas are saved to an Ideas board and can be turned into posts later. Of these six tool names, only `create_idea` is a create operation; the other five begin with get or list.